An analytics tool turns plain-English questions into database queries. To stop Claude from adding commentary, the developer ends each Messages API request with an assistant turn containing only the word `SELECT`, so that the reply continues from there.

This technique is called prefill, and Claude Fable 5.2 and Claude Mythos 5.2 don't accept it. A request that prefills the assistant message returns a 400 error on either model, the same behavior as on Claude Fable 5.1.

The replacement is an instruction in the system prompt. The developer deletes the partial assistant turn and states the desired output directly, for example:

```text
Reply with a single SQL query and nothing else. Begin the reply with SELECT.
```

With the prefill gone and that wording in `system`, requests to `claude-fable-5-2` or `claude-mythos-5-2` no longer trigger this error.